**How does a Claude Code job in GitLab turn its OIDC token into credentials that work with Amazon Bedrock?**

In Claude Code GitLab CI/CD (beta), the Amazon Bedrock example job does the exchange in `before_script`. It writes `$GITLAB_OIDC_TOKEN`, minted by GitLab from the `id_tokens:` block, to the file named in `AWS_WEB_IDENTITY_TOKEN_FILE`. It then assumes the role in `AWS_ROLE_TO_ASSUME` with a duration of 3600 seconds, and `jq` exports the three temporary credential values:

```yaml
- export AWS_WEB_IDENTITY_TOKEN_FILE="/tmp/oidc_token"
- printf "%s" "$GITLAB_OIDC_TOKEN" > "$AWS_WEB_IDENTITY_TOKEN_FILE"
- >
  aws sts assume-role-with-web-identity
  --role-arn "$AWS_ROLE_TO_ASSUME"
  --role-session-name "gitlab-claude-$(date +%s)"
  --web-identity-token "file://$AWS_WEB_IDENTITY_TOKEN_FILE"
  --duration-seconds 3600 > /tmp/aws_creds.json
- export AWS_ACCESS_KEY_ID="$(jq -r .Credentials.AccessKeyId /tmp/aws_creds.json)"
- export AWS_SECRET_ACCESS_KEY="$(jq -r .Credentials.SecretAccessKey /tmp/aws_creds.json)"
- export AWS_SESSION_TOKEN="$(jq -r .Credentials.SessionToken /tmp/aws_creds.json)"
```